# Self-check quiz: URL policies in the SDK browser toolset

The questions concern the beta browser toolset in Anthropic's Python and TypeScript SDKs. A URL policy is the function you pass as `url_policy` (Python) or `urlPolicy` (TypeScript) to vet each URL before the driver's `navigate` runs.

**1. A TypeScript config loader yields `undefined` for `urlPolicy`. Is navigation blocked?**
No. The SDK treats `undefined` as an option that wasn't passed, and URLs go unchecked. A `null` value behaves differently: every `navigate` to a URL is refused. Python's `None` has the same blocking effect.

**2. How does a policy say no, and who sees the reason?**
It raises `ToolError` in Python or throws it in TypeScript. Claude reads the message, and `navigate` doesn't run. A policy that simply returns has approved the URL.

**3. Why does this step come before parsing?**

```typescript
const parsed = URL.parse(withScheme.replaceAll("\\", "/"));
```

Here `withScheme` is the URL with a scheme ensured. Browsers read `\` as `/` in a web URL, so the check converts backslashes first. The Python counterpart makes the same replacement, parses with `urlsplit`, and returns `False` on `ValueError`. Both come from an example policy that isn't production grade. A production policy parses each URL as the browser would and never finds the hostname with a plain string split.

**4. An approved page redirects to `169.254.169.254`. Does the policy intervene?**
No. Redirects and clicked links can reach that cloud metadata address, other link-local addresses, private ranges, and loopback with a policy in place. Egress rules on the container can block the link-local and private addresses.

**5. Can network rules enforced outside the container protect `127.0.0.1`?**
No. Such rules can't block loopback, whether it is written as `127.0.0.1` or `localhost`.